**Branching a chat or checking running workflows in VS Code**

Someone working with Claude Code in VS Code who wants to see which workflows are running can bring up the agent map by typing `/workflows`. Someone who wants to branch the current conversation from the point just past its latest reply types `/fork`. Both commands reached VS Code in the same release, version 2.1.330, dated November 20, 2026.